Why would a multiagent session in Claude Managed Agents (beta) put some tasks on a smaller model than the one its coordinator uses? Consider pulling release dates out of a dozen long web pages. The pages add up to many input tokens, yet locating and copying the dates takes little difficult thought. Work of that shape, mostly searching, reading and extracting, is typical of delegated research, and it fits a cheaper worker model such as Claude Haiku 5.5.